**Adding system context while a tool call is pending**

When a Claude Managed Agents session has gone idle with tool events still pending, its stop reason is `requires_action`. To add system-level context at that point, build one request in which the tool result event comes first and the `system.message` event comes after it. The beta API refuses a standalone system message, or one paired with a `user.message`, for as long as those tool events are unresolved. The `user.message` pairing can be accepted in sessions that have async tools.